Adding a member, changing someone's role, creating a workload identity, and creating a credential are all restricted actions on a workspace that holds Red Team Access or Specialized Access in Anthropic's Cyber Verification Program. Being an Approved User (a person approved to work under the grant) does not by itself permit any of them. On the Granted Workspace, those actions are reserved for the customer's named administrators.